An agent built on Claude Platform might operate a browser, edit text, run bash, and search the web. Whatever browser use, text editor, bash, and web search store at rest can be encrypted with the organization's own key. The same goes for computer use, web fetch, code execution, structured outputs, MCP connector (beta), advisor tool (beta), and context management (beta). Customer-managed encryption keys (CMEK) provide this, with one limit: a CMEK organization can't use structured outputs with Claude Mythos or Claude Fable models.